**A misleading save confirmation in older Claude Code versions**

If Claude Code can't write a model pick to `~/.claude/settings.json`, the chosen model applies to the running session only and new sessions keep the earlier default. Versions older than v2.1.265 hid this failure, because their notice claimed success regardless. From v2.1.265 on, a failed write is reported with `couldn't save it as your default` and a reason. The text that the earlier versions showed despite the failed write was `saved as your default for new sessions`.